An artist who has never written Python can still have scripted changes made to a Blender scene by stating the goal in ordinary words. Claude handles both writing and running the code. Asking to see that code beforehand is an option, useful for checking it or for picking up how it works. This way of working comes with the Blender connector in Claude Desktop.